`container.id`, the `id` field of the top-level `container` object in a Claude Messages API response, identifies the container that the code execution tool used for that request. Passing that ID back in a following request makes it run in the same container. If no ID is passed, the request gets a new container, which is the default. The Anthropic Python SDK example below prints the full response, including the `container` object:

```python
import anthropic

client = anthropic.Anthropic()
response = client.messages.create(
    model="claude-opus-5-6",
    max_tokens=4096,
    messages=[{"role": "user", "content": "Run code to write the first 50 primes to a file"}],
    tools=[{"type": "code_execution_20250825", "name": "code_execution"}],
)
print(response.to_json())
```